**Q: My shell profile always exports `ANTHROPIC_API_KEY`. What should I change before running member-management scripts against the Claude Admin API?**

For a Claude Console organization, set `ANTHROPIC_AUTH_TOKEN` to an access token and unset `ANTHROPIC_API_KEY`. When both variables are set, the SDK and the `ant` CLI send the API key and not the token. Do this before you invite people or add, change, or remove members, in a shell that you keep for administration:

```bash
unset ANTHROPIC_API_KEY

ant auth login --profile admin --admin
export ANTHROPIC_AUTH_TOKEN=$(ant auth print-credentials \
  --profile admin --access-token)
```

The `--admin` flag adds the `org:admin` scope, which needs the admin role. The sign-in also makes `admin` the active CLI profile in your other shells, so switch back afterward.

Claude Enterprise organizations use the User management samples instead of these Admin API examples.